If a Zoom Meeting SDK app on Android shows its interface yet fails to join the meeting, check the role, the password field and the ZAK (the credential for host start flows) for wrong values, and check whether the meeting data is invalid. This diagnosis is given in the fast decision tree of the Meeting SDK Android 5-Minute Preflight Runbook, which belongs to the Zoom plugin for Claude.